**`type`, `label_id`, and `entra_tenant_id` in a label entry (Inference hooks)**

`type`, `label_id`, and `entra_tenant_id` make up a Microsoft Purview Information Protection label in the `labels` list of a file frame, the upload request that Inference hooks sends to an AI security server (Claude Enterprise; file checks are in beta).

```json
{
  "type": "mip",
  "label_id": "33333333-3333-3333-3333-333333333333",
  "entra_tenant_id": "44444444-4444-4444-4444-444444444444"
}
```

Both IDs are lowercase GUIDs without braces. `entra_tenant_id` is the tenant that the label names, or `null` if the label doesn't name exactly one tenant as a GUID.